How can a Claude API client stop thinking-block signature 400s from coming back? It only adds to the history and never changes it. Edited replays fail on Claude Opus 5.6, Sonnet 5.6, Fable 5.2 and Mythos 5.2 for all accounts, and on Opus 5.5, Sonnet 5.5, Haiku 5.5, Fable 5.1 and Mythos 5.1 when thinking is preserved. New guidance or a new tool set is sent as a mid-conversation `role: "system"` or tool-change message. A reminder scoped to a turn uses `clear_at` and is never deleted. Server-side context editing and summary-only compaction complete the set of replacements for edits.